Step six of the implementation workflow in plugin-dev's agent-development skill covers trigger scenarios, the situations in which a Claude Code plugin agent should be used. The agent's `description` frontmatter field should name 2-4 of them in prose, and a "When to invoke" section in the agent body then details them. The skill shows this format for the description:

```
Use this agent when [conditions]. Typical triggers include [scenario 1 in prose], [scenario 2 in prose], and [scenario 3 in prose]. See "When to invoke" in the agent body for worked scenarios.
```